Code that still calls `/v1/organizations/tunnels` is using Admin API endpoints that have been superseded. Those endpoints stay available for the length of a migration window, which gives existing integrations time to move. Their successor in the Claude API is the Tunnels API at `/v1/tunnels`. Anyone migrating should note that the successor is a research preview: calls to it need the header `anthropic-beta: mcp-tunnels-2026-06-22`, and changes can arrive with no deprecation period.